**Can double-clicking "attach" in my admin tool create duplicate Claude Tag Bundle attachments? And the same question for "detach".**

Duplicates can't occur. In the Claude Tag API (beta, Claude Enterprise organizations only), a given Bundle is attached to a given Slack channel or workspace at most once. The second attach request comes back `200` and returns the Bundle target that already exists, which is the record of that Bundle's attachment to that channel or workspace.

Detach behaves differently on a repeat: the second request returns `404`. Your tool can treat a repeated attach as ordinary success, but it needs to expect a `404` when the same detach is sent twice.